The provenance footer is attached to every response from Anthropic's internal Claude-based analytics agent. It reports three things: the source tier the answer came from (semantic layer › curated reference › raw table), how fresh the underlying data is, and who owns the data model. Anthropic's data team, writing in June 2026 in "How Anthropic enables self-service data analytics with Claude," says the footer doesn't make an answer more correct, but does help the consumer judge how much to trust it.